**Q: If Claude starts opening pages in my browser, how will I keep its tabs straight from my own? My tab bar is chaotic enough already.**

Claude in Chrome, the extension that lets Claude work on websites for you, puts the tabs it opens into a separate group with a different color. That makes it easy to tell which tabs Claude is using and which belong to your personal browsing. The `tabGroups` permission is what enables this grouping.

A second permission, `tabs`, covers the handling of the tabs themselves: it lets Claude open, close, and switch between them while completing tasks. Both are among the permissions you must grant to install and use the extension.